**Q: I came across "OpenAI Ads Optimizer" in the Claude marketplace. I assume OpenAI makes it, given the name?**

No. OpenAI Ads Optimizer is a plugin by Automations.app, listed in the Claude marketplace on claude.com. Its full title is "OpenAI Ads Optimizer by Automations.app", and the listing says plainly: "Not affiliated with or endorsed by OpenAI." The OpenAI name points to the product that the plugin deals with, OpenAI ChatGPT Ads. Automations.app describes the contents as independent educational skills for ChatGPT Ads, so they come from a third party and carry no endorsement from OpenAI.